**Why does my file list contain both `next_page` and `has_more`?**

*I removed `files-api-2025-04-14` from my Claude API calls and expected `after_id` to break on `GET /v1/files`. It still works, and I see old and new pagination fields together. My only beta header is `managed-agents-2026-04-01`.*

That header explains it. A request with `anthropic-beta: managed-agents-2026-04-01` and without `files-api-2025-04-14` gets the stable Files API shapes plus one compatibility allowance on `GET /v1/files`. The `before_id` and `after_id` cursors are still accepted, though you cannot combine them with `page` or `ids[]`. The list response also carries `has_more`, `first_id` and `last_id` next to `next_page`.

Later Managed Agents beta versions receive the plain shape, `{ data, next_page }`, in which you pass `next_page` back as the `page` query parameter.